**Existing MCP tool-calling code and the tasks design**

Host code that calls a tool and awaits its result needed no rewrite when tasks were proposed for the Model Context Protocol, since basic request semantics stayed the same. The existing form continued to work:

```typescript
const result = await client.callTool(
  {
    name: "analyze_dataset",
    arguments: { dataset: "large_file.csv" },
  },
  CallToolResultSchema,
);
```

Behind that call, the sketched SDK starts the request with `beginCallTool` and returns `request.result()`, which is how `callTool` is refactored in SEP-1686 (2025-10-20). That TypeScript-style code is non-normative pseudocode for the v1 SDKs, kept as history of the experimental `2025-11-25` tasks feature.